**Was there a form to fill out for the 2025 rate limit bumps on the Claude 4 models? I don't remember anyone on my team applying.**

Nobody had to apply if your account was on usage tier 1–4 rate limits. Anthropic increased Claude API rate limits for Claude Sonnet 4 on July 17, 2025 and for Claude Opus 4 on July 24, 2025. For customers with tier 1–4 rate limits, both changes applied immediately, with no action needed.

A third, narrower increase followed on August 26, 2025, when rate limits went up on the 1M token context window for Claude Sonnet 4 on the Claude API.